Sysdig has built an integration on the Claude Compliance API, which gives security platforms access to Claude activity data for Claude Enterprise plans and Claude Platform customers. The integration detects suspicious activity involving Claude credentials. It then correlates that activity with runtime and security events from the same machine. The result is that isolated API alerts become clear evidence of misuse, so security teams can respond to real threats with full context. A Sysdig setup guide covers the connection.